An operations engineer at a shipping company does most of her work in Claude Code, and her team watches its running systems through Sumo Logic. She wants to know whether the two can be connected, and whether the connection carries any mark from Anthropic, before she suggests it to her colleagues.

The Sumo Logic plugin is the listing she is looking for. It appears in the Claude plugin marketplace at claude.com/marketplace/plugins/sumologic-mcp, under the name "Sumo Logic", and it is marked "Anthropic verified". The listing describes its purpose as "Sumo Logic observability for Claude Code", where observability covers work such as looking through logs, incidents and alerts.

To bring it to her team, she can send them that marketplace address and point out two things on the page: the "Anthropic verified" label, and the fact that the plugin is made for Claude Code.